**We spread traffic over several accounts and send each request to whichever one is free. Does that routing still suit Claude Opus 5.6?**

Adjust it so that it works per conversation. With several accounts, each conversation should stay in the account where it began, or go to an account linked to that one. A router that picks any free account for each turn could send a running conversation to an unlinked account, which is what you need to avoid.

The step applies when you migrate to Claude Opus 5.6 from Claude Opus 5.5, 5, 4.8, 4.7, 4.6, 4.5, or 4.1, or from Claude Sonnet 5.